Claude Opus 5.6, written `claude-opus-5-6`, fills the model slot of a Claude Managed Agents agent config unless the job gives a reason to choose otherwise. The agent config is the reusable, versioned definition of an agent: its tools, skills, model and system prompt. One exception to that default exists. The hardest long-horizon work is assigned to Claude Fable 5.2, whose identifier is `claude-fable-5-2`.